After every production deploy, Sofia, a DevOps engineer at an online learning company, clicks through key pages, skims error logs, and types "looks fine" in the release channel. When she is in a meeting, the check waits and the deploy window shrinks.

She can hand this to a cloud scheduled task in Claude Code, a saved prompt with repositories and connectors that runs in the cloud (formerly a routine, now in research preview). She gives it an API trigger and has the CD pipeline call the task's endpoint after each production deploy, with an HTTP POST and a bearer token. The task runs smoke checks against the new build, scans error logs for regressions, and posts a go or no-go to the release channel before the deploy window closes.